Amara's role viewer prints a pair of braces where she expected a plain word. Her code treats one part of the role data as text, and the display for "Project Editor" looks broken.

The data comes from Get RBAC Role, the beta Claude API endpoint `GET /v1/organizations/rbac_roles/{rbac_role_id}` that fetches a role-based access control (RBAC) role for Claude Enterprise organizations only. In its example response, `source` is an object with a `type` field of its own. This excerpt shows the nesting:

```json
{
  "display_name": "Project Editor",
  "source": {
    "type": "built_in"
  },
  "type": "rbac_role"
}
```

To show `built_in`, Amara reads `type` inside `source`. She should keep it apart from the top-level `type`, which is `"rbac_role"` in the same example.